During a pilot, a help-desk engineer named Daniel sets the Google project and region on a data analyst's Mac, configures no sign-in method at all, and is surprised that Claude answers anyway. The explanation is a fallback in Claude Desktop on 3P with Google Cloud's Agent Platform. If none of `inferenceVertexCredentialsFile`, the OAuth client keys, the Workforce Identity keys or `inferenceCredentialHelper` is set, the Google client library uses the standard Application Default Credentials search path on the device. It looks in this order:

1. `~/.config/gcloud/application_default_credentials.json`
2. The environment's metadata server

The analyst already had the first file on her Mac, so the library picked it up. To control which identity the app uses, Daniel sets one of those four options explicitly: a service-account file, in-app Google sign-in, Workforce Identity sign-in or a credential helper.